A small publisher's manuscript-feedback tool ran untouched for months, and now every call to the Claude API fails. The code hasn't changed, and the config still names `claude-opus-4-1-20250805`.

That ID belongs to Claude Opus 4.1, which was retired on August 5, 2026. All requests to this model on the Claude API return an error, so retrying won't help. Anthropic's recommended upgrade is Claude Opus 5, and the fix starts with changing the model ID in the config to `claude-opus-5`.

There is one route for people who study Claude Opus 4.1 itself. Researchers can request ongoing access through the External Researcher Access Program. For the publisher's production tool, the path is the move to Claude Opus 5.